**Troubleshooting: asking Anthropic to remove data already sent through the Anthropic API**

**Situation.** You are a paid customer of the Anthropic API. While building an integration you sent a few hundred throwaway test prompts, and you would like Anthropic to clear them out.

**What is going on.** Removing particular data on request, as a one-off action, is called ad hoc deletion. Anthropic does not support ad hoc deletion for paid API customers, so the test prompts cannot be removed that way.

**Where to look next.** How data sent through the API is kept is a matter of retention. Anthropic publishes separate information on its data retention practices, and that is where it points paid API customers who ask about deletion. Read it to learn how your requests are held.

**A related question.** People who ask about deletion may also want to know whether their prompts will be used to train models. Anthropic does not use API data for training. There is one exception: a customer may have an agreement with Anthropic that states otherwise. If your organization has an agreement with Anthropic, check whether it says anything different about training before you rely on the default.

**In brief for paid API customers.**
- One-off deletion: not supported.
- How data is kept: described in Anthropic's data retention information.
- Training on API data: not done, unless your agreement with Anthropic states otherwise.